If a bootstrap server's JSON response tries to set request headers for the bootstrap fetch, name a headers helper script, or skip the consent prompt, Claude Desktop on third-party (3P) deployments disregards those values. The Enterprise Admin Console cannot set them either. Only two places work: an MDM profile and the local configuration file. The three keys under this MDM only restriction are `bootstrapHeaders` (static headers), `bootstrapHeadersHelper` (the script's path) and `trustBootstrapDelivery` (the consent switch).